**Comparison: one huge repo versus work spread across many**

Anthropic's article "The path to an AI-native SDLC: where and how to start" advises Claude Code teams on two contrasting layouts: a very large monorepo, where many packages share one repository, and work scattered across many repos, tools, services and teams.

| Concern | Very large monorepo | Many repos, tools or teams |
|---|---|---|
| Finding information | A code intelligence plugin lets Claude find symbols without a file scan. | Claude is allowed to query each place that holds information about a change, under current access rules. |
| Removing unwanted material | Reads of generated and vendored code are prevented. | An old document is removed, or the tool is fixed, when Claude gives a wrong answer. |
| Checking | Every area has its own test and lint commands. | Claude is tested with questions that senior engineers can answer. |
| Changes that cross boundaries | A change across packages is planned first and kept in one session. | Each team writes a sub-spec, and these are compared for gaps and overlaps before the build starts. |
| Ownership | One owner looks after the shared setup. | One owner holds the spec when a change spans several services and teams. |

Order matters in the many-repo case. The authors say to connect Claude to the systems that a change uses before adjusting review. That work begins with one real change and a list of each place that has information about it, such as repos, the tracker and design documents. A sub-spec, in their description, links back to the main spec and states what the team is responsible for.

One further option concerns intent, the plan-stage artifact written as intent.md. Anthropic's AI-native SDLC playbook suggests giving it a dedicated repo only when intent spans many repos.